# Troubleshooting: reading a Managed Agents deployment run

These entries concern the response of Get Deployment Run, a beta Claude API endpoint for Claude Managed Agents. A deployment run is the record of one execution of a deployment.

## The run does not show whether my session is still going or has finished

A deployment run is not built to answer that question. The `BetaManagedAgentsDeploymentRun` object notes the success or failure of session creation and nothing about the session's later lifecycle. Fetching the run repeatedly will not report the session's progress.

## My parser treats `error` as a string and breaks

In the response, `error` is an object with two members, `message` and `type`:

```json
"error": {
  "message": "message",
  "type": "environment_archived_error"
}
```

Read `error.type` for the kind of error, such as `"environment_archived_error"`, and `error.message` for the text.

## I cannot find the scheduled time at the top level

The `scheduled_at` timestamp is nested in `trigger_context`, next to a `type` that the example response sets to `"schedule"`:

```json
"trigger_context": {
  "scheduled_at": "2019-12-27T18:11:19.117Z",
  "type": "schedule"
}
```

The timestamp at the top level is a different field, `created_at`.

## I am looking for a field that is not there

Compare the name with the top-level keys of the example 200 response: `agent`, `created_at`, `deployment_id`, `error`, `id`, `session_id`, `trigger_context` and `type`. The top-level `type` is `"deployment_run"`. The nested objects have `type` members of their own, so confirm which level your code is reading.